To have a Claude Code plugin appear in the UI as "Deploy Tools" while its identifier stays `deploy-tools`, add a separate label to the manifest, `plugin.json`. This label may hold spaces and mixed case, and it plays no part in lookup or in component namespaces such as `deploy-tools:reviewer`. The field is `displayName`. For a marketplace-installed plugin, check the marketplace entry as well, because a `displayName` there takes precedence over the manifest's.

```json
{ "name": "deploy-tools", "displayName": "Deploy Tools" }
```